The video-sdk/web skill in the Zoom plugin for Claude gives guidance on building custom video sessions in the browser with JavaScript or TypeScript. Its documentation states that it is based on Zoom Video SDK for Web v2.3.x. The skill's file is `partner-built/zoom-plugin/skills/video-sdk/web/SKILL.md` in the anthropics/knowledge-work-plugins GitHub repository.